**Q: We'd like everyone to browse our skills but only a few maintainers to add or remove them. Do the stock roles on Google Cloud split that way?**

Yes. For Claude Models on Google Cloud (Anthropic managed), give browsers `roles/claude.viewer`. It includes `skills.list` for `GET /v1/skills` and `skills.get` for reading a skill, its versions and their content. Those two permissions also come with the User and Admin roles. Maintainers need `roles/claude.user` or `roles/claude.admin`, the only predefined roles with `skills.create` (`POST /v1/skills`), `skills.delete` (`DELETE /v1/skills/{skill_id}`) and `skills.update`, which adds and removes versions. The roles aren't limited to skills: Viewer carries every `get` and `list` permission on workspace resources, and User carries every workspace-resource permission.